Henrik administers tools for a design agency and tracks who holds which role in each Workspace using a hand-edited spreadsheet. Someone has asked whether a project lead is an admin of the client Workspace, and he doesn't trust the spreadsheet to be current.

He can ask the Claude API directly. Get Workspace Member, an endpoint in the beta organization section of the reference, returns one user's membership, including their role. Henrik calls `GET /v1/organizations/workspaces/{workspace_id}/members/{user_id}` with the Workspace's ID and the project lead's ID:

```bash
curl https://api.anthropic.com/v1/organizations/workspaces/$WORKSPACE_ID/members/$USER_ID \
    -H 'anthropic-version: 2026-10-21' \
    -H "Authorization: Bearer $ANTHROPIC_API_KEY"
```

He then reads the `workspace_role` field in the JSON reply. In the example response that field has the value `"workspace_admin"`, so the line appears as `"workspace_role": "workspace_admin"`.